**On my Mac, commands in Claude Code's sandbox can't connect to my SSH agent's socket. Can I open only that one?**

Yes. List its path in `sandbox.network.allowUnixSockets`, an array of Unix socket paths that sandboxed commands may connect to on macOS:

```json
{
  "sandbox": {
    "network": {
      "allowUnixSockets": ["~/.ssh-agent.sock"]
    }
  }
}
```

The key is unset by default, so the macOS sandbox blocks every Unix socket until you add one. Choose entries carefully, since a single path can grant broad access. Allowing `/var/run/docker.sock`, for instance, lets a sandboxed command control the Docker daemon. Claude Code ignores this list on Linux and WSL2. It can go in any settings file, with limits on project and local settings.